A CA key held in the deployment is the outcome under two of the three certificate options for MCP tunnels in Claude Enterprise, and one of those two has you create the certificate authority (CA) yourself. That option, where the setup component of the tunnel stack still handles issuing and renewing the proxy's server certificate, is named "your own CA". It won't satisfy a rule that the key stays out of the deployment; only "your own server certificate" does.